Having heard that Claude now refuses requests that compel a tool call, the lead of an online auction site scheduled a rewrite of the bid-checking service, which runs on Claude Fable 5. The service depends on this `tool_choice` setting so that every bid is verified:

```json
{"type": "tool", "name": "verify_bid"}
```

No rewrite is needed for that model. Claude Fable 5 and Claude Opus 5 accept forced tool use, both `{"type": "any"}` (at least one tool) and `{"type": "tool", "name": ...}` (one named tool). The rejection is specific to certain models and does not cover the whole Claude API.

The work becomes necessary on a move to Claude Fable 5.1 or 5.2, Claude Mythos 5.1 or 5.2, Claude Opus 5.5 or 5.6, or Claude Sonnet 5.5 or 5.6, where both values return a 400.